A terminal program that drafts release notes should print Claude's words as they appear and then hand the complete reply to a publishing step. The Java code is synchronous, and its author currently sends the request twice: once for the live display and once for the whole result.

One streamed request covers both with the Anthropic Java SDK's `MessageAccumulator`, a helper that builds a `Message` from streaming events. Add a `Stream.peek()` call at the start of the pipeline so that each event is accumulated. The later steps pick out text deltas, the small pieces of new text, and print them.

```java
MessageAccumulator messageAccumulator = MessageAccumulator.create();

try (StreamResponse<RawMessageStreamEvent> streamResponse =
         client.messages().createStreaming(createParams)) {
    streamResponse.stream()
        .peek(messageAccumulator::accumulate)
        .flatMap(event -> event.contentBlockDelta().stream())
        .flatMap(deltaEvent -> deltaEvent.delta().text().stream())
        .forEach(textDelta -> IO.print(textDelta.text()));
}

Message message = messageAccumulator.message();
```

`createParams` is the `MessageCreateParams` request, and the code uses JDK 25 style `IO` output. The publishing step receives `message`.